**Q: I pulled a spend limit from the Claude organization API and the amount reads "50000". We bill in US dollars, so that's a fifty-thousand-dollar cap, correct?**

No, it is $500.00. The `amount` field of a `SpendLimit` object is given in the minor unit of the limit's `currency`, which for USD is cents. The value is a non-negative integer written as a decimal string, so it appears in quotes:

```json
{
  "amount": "50000",
  "currency": "USD"
}
```

The field can also be `null`. That value means no numeric cap is configured at that particular scope. It does not settle whether spending is limited at all. To see whether a limit applies, check the effective report at `GET /v1/organizations/spend_limits/effective`.